**Q: I put `SendMessage` in my subagent's `disallowedTools`, so my Claude Code teammate can't message anyone, right? It seems to be messaging anyway.**

What you're seeing is expected. For an in-process teammate (one you open from the agent panel) in Claude Code's experimental agent teams, the tools named in the subagent definition's `disallowedTools` are removed from the teammate's set, with an exception. `SendMessage` stays available even when the list names it. So do the Task tools that Claude Code adds in a session that has them: `TaskCreate`, `TaskGet`, `TaskList`, and `TaskUpdate`. Use `disallowedTools` to take away the teammate's other tools, but don't rely on it to cut an in-process teammate off from messaging or from the shared task list.